A freelance developer has built a website for a pottery studio, and the owner now wants to sell single classes, run a monthly membership and send bills to corporate groups. The developer already works with Claude and wonders whether something ready-made exists for this payment work.

The Claude plugin marketplace on claude.com lists a plugin called PayPal, at claude.com/marketplace/plugins/paypal. Its listing describes it as a "PayPal development plugin for Claude" for integrating payments, subscriptions, invoices, disputes and more, using PayPal's APIs and MCP (Model Context Protocol) server. The studio's three needs match that description: class sales are payments, the membership is a subscription, and the group bills are invoices. To get the plugin, the developer opens the listing and selects its "Add to Claude" link, which opens in a new tab.